Claude Managed Agents has beta status under the header `managed-agents-2026-04-01`, and it falls outside zero data retention (ZDR) eligibility. Self-hosted Managed Agents under Legacy ZDR is the exception, and it refers to running the whole service yourself. Sessions are stateful resources, so a session's transcript persists until you delete it.